A gym member named Hannah keeps her workout logs in Fysigo and is thinking about using them from Claude. Two questions hold her back. Will she need to enter her login every time, and would Claude be looking at more than she herself can open?

The marketplace listing for the Fysigo plugin for Claude addresses both in one sentence: "You sign in to Fysigo once; Claude only sees what you can see in the app." By the listing's account, a single sign-in to Fysigo is enough, and Claude's view is limited to the view of the person who signed in. Anything that Hannah cannot see in the Fysigo app is therefore not visible to Claude either. The plugin is for users 18 and over only, and it works through the Fysigo MCP connector.